A shipping dashboard's agent has to run a carrier's command-line tool, which needs an API key. The carrier offers no MCP server, so the developer has been pasting the key into the prompt.

Vaults, the credential stores in Claude Managed Agents, cover this case too. Alongside MCP credentials, a vault holds `environment_variable` credentials for non-MCP services: CLIs, SDKs and direct API calls. The developer creates the carrier credential with the beta SDK method `client.beta.vaults.credentials.create` and attaches the vault to the session through `vault_ids`.

The real key is substituted at egress, when the request leaves the sandbox where the agent's tools execute. Inside the sandbox, the tool sees only a placeholder. One condition limits this: if a service sends the secret back in its response, the sandbox can see it.